**The "Use account memory" setting in Claude projects**

"Use account memory" is a setting located under Memory on a Claude project's page. Turning it off keeps that project's memory fully separate from chats outside of projects. With the setting left on, Claude uses the project's memory alongside memory from non-project chats, and, if the user has memory turned on, can reference the project's new memory in chats outside of projects.